**`MCP tool ... (passed via --permission-prompt-tool) not found` in Claude Code**

This Claude Code error reports that the tool named in the `--permission-prompt-tool` flag wasn't among the connected MCP (Model Context Protocol) tools when the run first needed a permission decision. It has two causes: the tool's server never connected, or no connected server exposes a tool with that name. The message quotes whatever tool name you passed:

```text
Error: MCP tool mcp__permissions__approve (passed via --permission-prompt-tool) not found. Available MCP tools: none
```

After `Available MCP tools:`, Claude Code lists the MCP tools that were connected.